**The `agent` setting and `--agent` flag in Claude Code**

`agent` is a Claude Code setting, added in version 2.0.59, that configures the main thread with a specific agent's system prompt, tool restrictions, and model. Its command-line companion, the `--agent` CLI flag, arrived in the same release. The flag overrides the `agent` setting, and the override applies to the current session.